**`policy_attestations`: where an EFS eligibility mark is recorded**

`policy_attestations` shows whether a platform on Claude Platform has marked a customer as eligible for Enterprise Frontier Safeguards (EFS). The field belongs to the customer's user profile and is spelled `policyAttestations` in the Java and PHP SDKs and `PolicyAttestations` in the C# and Go SDKs. Read it from a response retrieved with the `platform-efs-attestation-2026-11-05` beta. If the request leaves that beta off, the field might come back empty, and such a response can't confirm a mark.